Cents, not dollars, are the unit when limiting what a session may spend in the Claude Managed Agents beta. An `amount` of `"500"` means $5, and `"2500"` means $25.00. The figure is sent as a string, not a number. The cap has to be set at creation, since it cannot be added afterward, and it goes in the CreateSession field `budget`.

```json
{
  "agent": "agent_abc123",
  "environment_id": "env_abc123",
  "budget": {
    "type": "limit",
    "max_list_cost": { "amount": "500", "currency": "USD" }
  }
}
```